# Four mistakes when scripting the Claude Code `open` URL for VS Code

Scripts can bring up a Claude Code tab in VS Code through the extension's URL, `vscode://anthropic.claude-code/open`. These are errors to avoid when building on it.

**Using one launcher for every platform.** The URL stays the same, but the command that opens it differs by shell:

| Shell | Command |
| - | - |
| macOS | `open "vscode://anthropic.claude-code/open"` |
| Linux | `xdg-open "vscode://anthropic.claude-code/open"` |
| Windows PowerShell | `Start-Process "vscode://anthropic.claude-code/open"` |
| Windows CMD | `start "" "vscode://anthropic.claude-code/open"` |

Note the empty pair of quotes after `start` in the CMD form.

**Passing raw text as the prompt.** The optional `prompt` parameter requires URL-encoded text. The phrase "review my changes" has to be written as in `vscode://anthropic.claude-code/open?prompt=review%20my%20changes`.

**Expecting the prompt to be sent.** The text lands in the prompt box and waits. It isn't submitted automatically, so a script that counts on Claude starting work by itself will leave a tab with an unsent message.

**Assuming that `session` always resumes.** The optional `session` parameter takes the ID of a session to resume, and that session must belong to the folder open in VS Code. If the extension doesn't find the session, the result is a fresh conversation. A tab opening is therefore no proof that the earlier session was restored.